JSON response mode, enabled with `json_response=True` on the Python `FastMCP` constructor, makes a Model Context Protocol (MCP) server return only the final tool result as plain JSON. It fits when streaming responses aren't needed, when simpler, non-streaming HTTP responses are preferred, or when the server integrates with systems that expect plain JSON.

```python
mcp = FastMCP(json_response=True)
```

The cost is that progress messages and log statements aren't delivered while a tool executes.